**Q: I looked for a workspace argument on `messages.create` in the Claude Python SDK. How do I pick the workspace for just this one call?**

Send it as a header through `extra_headers`. The header is `anthropic-workspace-id`, and its value is the workspace's ID:

```python
client = Anthropic()  # reads ANTHROPIC_API_KEY

message = client.messages.create(
    model="claude-opus-5-6",
    max_tokens=1024,
    messages=[{"role": "user", "content": "Hello, Claude"}],
    extra_headers={"anthropic-workspace-id": "wrkspc_01AbCdEfGhJkLmNpQrStUvWx"},
)
print(message.content)
```

Substitute your own `wrkspc_` ID. The header set this way applies to that single request. A Developer API key scoped to the organization needs the header on every Claude API request. With a key scoped to one workspace, you can drop the `extra_headers` argument entirely; if you keep it, it must name that key's own workspace.